**Can someone show me a minimal TypeScript call for a cloud environment in Claude Managed Agents? The agent needs npm and its MCP servers, but not the open internet.**

Call `client.beta.environments.create` with a `name` and a `config`. An environment is the reusable template that Anthropic starts containers from. Set `config.type` to `"cloud"` and nest `networking` inside `config`, next to `type`:

```ts
const env = await client.beta.environments.create({
  name: "my_env",
  config: {
    type: "cloud",
    networking: { type: "limited", allow_package_managers: true, allow_mcp_servers: true },
  },
});
```

The `limited` policy denies outbound traffic by default. Here `allow_package_managers: true` opens PyPI, npm and similar registries, and `allow_mcp_servers: true` opens the MCP server endpoints that the agent has configured. Both flags default to `false`, so your case needs them set explicitly.